A code-migration agent written in Java hands Claude long jobs, such as updating a module at a time. The developer counts tokens in his own loop to keep each job within bounds, and he would prefer to state a token allowance for the job in the request.

Task budgets on the Claude API match that need. In the Java SDK they are a beta feature, so the agent calls `client.beta().messages()` and builds the request with the `MessageCreateParams` from `com.anthropic.models.beta.messages`.

The budget is nested inside the output configuration. A `BetaTokenTaskBudget` is passed to `.taskBudget(...)` on a `BetaOutputConfig` builder, and that configuration is passed to `.outputConfig(...)` on the request builder. In outline, with the remainder of the chain elided:

```java
.outputConfig(BetaOutputConfig.builder().taskBudget(BetaTokenTaskBudget.builder()...))
```